`error.details.error_code` is the response body field where the Set RBAC Group Claude Code Managed Settings endpoint (beta Claude Code Managed Settings API, Claude Enterprise organizations only) reports its specific errors. Among its possible values, `cmek_feature_unsupported`, `cmek_key_disabled`, `request_body_timeout`, `settings_document_limit_exceeded` and `settings_history_limit_exceeded` come with HTTP status 400, and `sandbox_egress_restricted` comes with HTTP status 403. The endpoint can also return the general HTTP errors of the Claude API.